While wiring up an assistant for a wedding-planning site, a Ruby developer needs to pass a couple's request into a running Claude session. He types `send` from habit and wonders whether the underscore in a colleague's code is a typo.

The colleague's spelling is correct. In the Anthropic Ruby SDK, the method for sending session events is `send_`, with a trailing underscore, and it is reached through the client's `beta` namespace:

```ruby
client.beta.sessions.events.send_
```

The line shows the method path without its arguments: `client`, an `Anthropic::Client`, followed by `beta`, `sessions`, `events` and `send_`. If the site uses OpenTelemetry tracing, he can make this call inside a block such as `tracer.in_span("plan_wedding") do ... end`. His own span, the record of that operation, then contains the SDK span, which contains the Claude API span.